**My IDE says `Thinking` is a `ThinkingConfigParam?`, yet I want to pass a `ThinkingConfigAdaptive`. Do I have to wrap it somehow for the Claude C# SDK?**

No wrapper is needed. In the Anthropic C# SDK, the `Thinking` property of `MessageCreateParams` has the type `ThinkingConfigParam?`, and that type converts implicitly from the concrete variant classes, `ThinkingConfigAdaptive` among them. Assign the variant straight to the property:

```csharp
using Anthropic.Models.Messages;

var parameters = new MessageCreateParams
{
    Model = "claude-opus-5-6",
    MaxTokens = 16000,
    Thinking = new ThinkingConfigAdaptive { Display = Display.Summarized },
    Messages = [new UserMessageParam { Content = "Solve: 27 * 453" }],
};
```

The compiler applies the conversion. This example requests adaptive thinking on Claude Opus 5.6, where Claude decides when and how much to think.